**Once I issue a hold through the `legal-hold` skill, it locks down the mailboxes and shared drives so nothing gets deleted, correct?**

It does not. The `legal-hold` skill in the litigation-legal plugin of Anthropic's claude-for-legal repository does not enforce preservation and does not reach into systems. Its job is to issue the notice, while IT and the custodians (the people who receive the notice) do the actual preserving.

The skill does help with one risky moment. When a custodian has left the company, it flags the departure so that IT can preserve that person's material at system level. During a refresh it treats the departed employee's files and email archive as a preservation action item and records it in the matter's `history.md`. Acting on that flag remains IT's work.